Sofia leads a platform team and wants to see only the company-owned Plugin collections that pull from GitHub. Her script currently downloads everything and discards most rows.

List Plugin Marketplaces in the Claude API, which lists the marketplaces Plugins live in, has two filters for this. `owner_type` takes `organization` for the organization's marketplaces or `user` for members' personal ones. `source` takes `manual` for marketplaces whose Plugins are uploaded, or `github`, `gitlab` or `public_git` for those synchronized from a Git repository.

```bash
curl "https://api.anthropic.com/v1/organizations/plugin_marketplaces?owner_type=organization&source=github" \
    -H 'anthropic-version: 2026-10-21' \
    -H "Authorization: Bearer $ANTHROPIC_API_KEY"
```

A fifth source value, `directory`, stands for Anthropic's own catalog, which this endpoint never lists. The endpoint is part of the Plugins API, available to Claude Enterprise organizations only, and not to those with HIPAA readiness enabled.